**A slice of the eval yields a direction**

A slice of the eval is a subset of a project's test tasks, used for a Claude API latency measurement when the budget can't hold repeated runs on the full set. It lets the repeats that expose noise still happen, at lower spend. The price is precision: what comes out is called a direction (faster or slower), not a number to quote.